Kenji, a contractor automating a nonprofit's Slack setup, writes a report that prints an identifier for whichever level switched Claude on. He assumed every level carries an ID, but for two of them he finds nothing to print.

That is how the schema is built. The Anthropic Terraform provider's `anthropic_beta_claude_tag_slack_workspace` data source, in public beta, names the settings level a value comes from under `sources`. Beneath `sources.enabled` (whether Claude is on) and `sources.environment_id` (where Claude's sessions run), the `default` and `slack_default` levels have empty nested schemas. They hold no identifier attributes at all.

The other four levels do carry identifiers: `slack_channel` and `slack_parent_channel` have `slack_channel_id`, `slack_workspace` has `slack_workspace_id`, and `slack_grid_channel` has a `slack` block. Kenji's report should print the level's name for `default` and `slack_default`, and look for an ID only on the other four.